At its broadest, client-side fallback covers twelve Claude models. This beta SDK middleware, which retries refused Messages API requests on other models, supports Claude Fable 5.2, Fable 5.1, Fable 5, Mythos 5.2, Mythos 5.1, Mythos 5, Opus 5.6, Opus 5.5, Opus 5, Sonnet 5.6, Sonnet 5.5, and Haiku 5.5. The complete set appears on four platforms: the Claude API, Claude Models on Google Cloud (Anthropic managed), Claude Models on Google Cloud (Google managed), and Microsoft Foundry (hosted on Anthropic).